Halfway through a long analysis run, a teammate on a soil-testing platform removed the sample dataset Claude was working on. The run finished normally, so the developer assumes the dataset is still there and schedules another pass.

That second pass should not be counted on. In the Files API, a file becomes inaccessible through the API shortly after deletion, although it may persist in active Messages API calls and their associated tool uses. The first run finishing is consistent with that behavior and says nothing about new requests.

Deleted files cannot be recovered, whether removed with `DELETE /v1/files/{file_id}` or with this Python call:

```python
client.files.delete(file_id)
```

Files that users delete are deleted in accordance with Anthropic's data retention policy. To repeat the analysis, the developer uploads the dataset again from the team's own copy and references the new `file_id`.